**Thinking invalid from one point onward after compaction**

If all retained thinking blocks past a certain position in `messages` become invalid after a Claude API compaction (beta, `compact-2026-09-04`) on a preserved-thinking model like claude-mythos-5-1, look at what was inserted at that position. An entry added to restate an instruction or tool change has this effect when it sits ahead of the retained turns or among them; it belongs after your new `user` message instead. The entry in question is a mid-conversation `role: "system"` message.